**Who creates the tokens for an MCP tunnel in Claude Enterprise?**

*I'm the engineer deploying our tunnel stack. Where do the tokens come from, and can I reuse one for a second tunnel?*

Tokens come from an Owner, meaning someone with the Owner or Primary Owner role. That person creates both kinds in claude.ai and picks each token's lifetime. The two kinds are connect tokens, which let a tunnel client connect and receive the tunnel's requests, and setup tokens, which let the stack's setup component manage the tunnel's certificate authorities.

Reuse isn't possible, because a token is valid for a single tunnel. Your second tunnel needs tokens of its own, so ask the Owner to create them for that tunnel.